# Briefing: Linear API Names to Avoid

The linear-api skill reference in Anthropic's claude-tag-plugins repository flags several names in the Linear GraphQL API. Three are deprecated and two do not exist at all.

| Avoid | Problem | Use instead |
|---|---|---|
| `private` on a team | Deprecated | `visibility` |
| `currentCycle`, `previousCycle` on a team | Do not exist | `activeCycle`, `cycles(filter, first)` |
| `state` on `Project` | Deprecated string field | `status` |
| `projectArchive` | Deprecated | `projectDelete` |

**Team settings.** A query about a team should ask for `visibility` alongside its other settings: `id`, `key`, `name`, `description`, `icon`, `color`, `cyclesEnabled`, `defaultIssueState` and `triageEnabled`. The people on the team are read through `members` and `memberships`, and its own labels through `labels`.

**Cycles.** A cycle is a dated period with a start and an end. The one now running is `team { activeCycle }`, and the team's other cycles are reached through `team { cycles(filter, first) }`.

**Project stage.** The replacement field is read as `status { name type }`. Its `type` takes six values: `backlog`, `planned`, `started`, `paused`, `completed` and `canceled`. A separate field, `health`, is limited to `onTrack`, `atRisk` and `offTrack`.

**Project removal.** Trashing a project is done with `projectDelete(id)`, and restoring it with `projectUnarchive(id)`. The milestone operations carry no such warning: `projectMilestone(id)` and `project { projectMilestones }` read milestones, and `projectMilestoneCreate(input: {projectId, name, targetDate})` adds one.